A warehouse-robotics team is wiring its self-hosted Claude Managed Agents server to a mail relay for risk alerts. The developer has filled in the host, sender and username in the settings file, and is wondering where the password goes. A second site uses an internal relay with no login at all.

For the first relay, the password is set as `CMA_MAIL__PASSWORD` in the server's environment. It is an environment-only setting and pairs with `username` in the `mail` block. On Docker Compose it goes in `.env`, and on Kubernetes it goes in a Secret.

For the relay that needs no sign-in, the developer removes `username` and sets no password:

```yaml
mail:
  host: smtp.example.com
  from: cma-server@example.com
  recipients:
    - alerts@example.com
```

The username and password are set together or not at all. With only one of them, the server can't send email.